**I'm designing the UI for an MCP client. Once I've opened the server's URL in the browser, can I just show a spinner and wait?**

A spinner alone isn't what's recommended. For URL mode elicitation, where a Model Context Protocol (MCP) server sends the user to an external page, specification version 2026-07-28 says clients should provide manual controls. Those controls let the user retry the original request, cancel it, or otherwise resume interacting with the client.

This is a SHOULD-level recommendation rather than a MUST. It matters because the browser interaction happens out of band and your client is not directly informed of the outcome. The protocol doesn't mandate a specific interface pattern, so the form those controls take is your choice.